**Checking on, answering, or redirecting a task from elsewhere**

To see how a task is going, reply to a question from Claude, or change its direction while away from the device you began on, open the same session from a different surface. The completed output can later be picked up from whichever surface you are using, no matter where the task started. This workflow belongs to Claude Cowork in the cloud, whose sessions are saved to your Claude account. Cowork on web and mobile is in beta on Team plans and needs an owner to enable it on Enterprise.